A student building his first browser automation project wants to move between the fields of a library catalogue form, submit it, and dismiss a pop-up. None of the keys involved is a letter, and he is unsure how to write them.

The `key` action of the browser toolset in the Claude API's beta Messages reference supports common key names. The examples it lists are "Return", "Tab", "Escape" and "BackSpace". The action's input type is `BetaBrowserKeyInput`, and its job is to press a key or key chord.

These names work within the action's usual syntax, in which a space sequences presses and "+" combines modifiers with a key. Pressing Tab twice and then Return is therefore written "Tab Tab Return". The same key names also apply to the `hold_key` action, which holds a key down for a duration and then releases it.